An auction house's valuation helper looks up past sale prices one lot at a time. Its developer wants a single script to handle a whole catalog, and he plans to copy over two existing settings: guaranteed schema matching on the lookup tool and a ban on simultaneous calls.

Programmatic tool calling on the Claude API handles the catalog: Claude writes code that calls the lookup inside a code execution container, using `code_execution_20260120` or a later tool version. Neither old setting can come along:

* Tools with `strict: true` (structured outputs) are not supported with programmatic calling.
* `disable_parallel_tool_use: true` (the parallel tool use setting) is not supported with programmatic calling.

To move ahead, he drops `strict: true` from the lookup tool, stops sending `disable_parallel_tool_use: true`, and adds `"allowed_callers": ["code_execution_20260120"]` to the tool definition.